An accountant at a furniture wholesaler is tidying how card purchases are labeled and wants to know exactly which operations he could reach from Claude. The wholesaler uses Pliant, a corporate card and spend management platform. The Pliant connector's listing in the Claude marketplace names its tools, the operations that it offers. For transactions and accounting they include:

```
attach_receipt
code_transaction
create_accounting_dimension
delete_accounting_dimension
```

Six more concern custom fields and their options:

```
create_custom_field
create_custom_field_option
deactivate_custom_field
deactivate_custom_field_option
delete_custom_field
delete_custom_field_option
```

The six follow a pattern: create, deactivate and delete each exist once for a custom field and once for a custom field option. For accounting dimensions, the named tools are create and delete. The listing states that changes require the user's approval and that Claude only accesses data permitted by the user's Pliant role.